**One of our service accounts is already in a workspace. With the Anthropic TypeScript SDK, how do I inspect that membership, change it, or take the account out again?**

Three beta methods on `client.beta.organization.workspaces.serviceAccounts` handle a single membership. They share one path and use different HTTP methods.

```ts
// Path: /v1/organizations/workspaces/{workspace_id}/service_accounts/{service_account_id}
client.beta.organization.workspaces.serviceAccounts.retrieve(serviceAccountID, { ...params }); // GET
client.beta.organization.workspaces.serviceAccounts.update(serviceAccountID, { ...params });   // POST
client.beta.organization.workspaces.serviceAccounts.remove(serviceAccountID, { ...params });   // DELETE
```

The first argument to each is the service account ID, although the path also contains the workspace ID. `retrieve` and `update` return `BetaServiceAccountWorkspaceMember`, while `remove` returns `ServiceAccountRemoveResponse`. The `client` variable stands for your Anthropic SDK client.